**`results/baseline/`, `results/v1/` and `fold-returns.diff`**

In the support-desk `example-run/` folder of Anthropic's `anthropics/single-agent-loop-kit`, `results/baseline/` contains 24 graded rows and 24 traces for the system as it started. `results/v1/` contains the same for the returns fold, the change that folded the returns subagent into the main agent, and adds `change.md`, a one-line note of what changed. The code change behind v1 is stored as `fold-returns.diff`.